`result_code` explains the outcome "unconfirmed" on the Claude Compliance API activity `mcp_server_managed_auth_issuer_registered`, recorded when an administrator asks an MCP server's authorization server to trust an identity issuer. "authorization_server_unavailable" means the server could not be reached, did not answer in time, answered with a server error, or sent an answer too long to read. "authorization_server_redirected" means it answered with a redirect, which is not followed. "authorization_server_invalid_response" means its answer could not be understood. "internal_error" means an error at Anthropic, so it is not known whether the request was sent. More values may be added over time.